Yusuf, who runs engineering for a dog-walking marketplace, exports a freshly issued admin token in his terminal and runs a script to remove a departed contractor from a Claude project. The call acts as if the token weren't there. His shell profile still exports the app's everyday key.

When both `ANTHROPIC_API_KEY` and `ANTHROPIC_AUTH_TOKEN` are set, the Anthropic SDK and the `ant` CLI send the API key. An access token with the `org:admin` scope in `ANTHROPIC_AUTH_TOKEN` is used only once the other variable is gone. If the leftover key is scoped to a single workspace (the project area), the Admin API endpoints don't accept it.

```bash
unset ANTHROPIC_API_KEY
```

The Python SDK then reads the token:

```python
import anthropic

client = anthropic.Anthropic()

removed_member = client.organization.workspaces.members.remove(
    "user_01WxYzAbCdEfGhJkMnPqRsTu",
    workspace_id="wrkspc_01JwQvzr7rXLA5AGx3HKfFUJ",
)
```